An automation consultant looks after three projects for a client: an agent that refactors code for hours, one that operates a desktop by looking at screenshots, and a workflow that reviews scanned contracts. He asks which of them would gain from no longer re-uploading their history each turn.

All three match the uses Anthropic names for message threads, the Messages API feature in public beta since November 2, 2026. Anthropic says it is best for active sessions where latency matters. In long-running coding agents, each tool result or file edit adds to the conversation. In computer use agents, screenshots stay with the thread, the conversation held between turns, instead of being re-uploaded on every turn. In document- and image-heavy workflows, requests are made smaller. For each project he adds the `thread` parameter to the Messages API requests. Sessions need to stay active, as a thread expires 5 minutes after its last request.